**What does Allow for all tasks do for a plugin's tool?**

*A prompt in Claude Desktop on 3P offered me "Allow for all tasks" for a tool from a plugin I installed myself. What am I agreeing to, and can I take it back?*

In the Claude tab, that button is available for a remote MCP server's tool in any plugin, even one your organization didn't provide, unless an administrator setting removes it. After you click it, Claude uses the tool without asking in later sessions and conversations in **Manual**. In **Auto**, the safety classifier still reviews each call.

The approval is saved on your device and covers that tool of that plugin's server at that address. To remove it, go to **Plugins** and open the plugin's page.